# Alter Domus's AI Adoption in Stages

This timeline orders the events in Anthropic's customer case study on Alter Domus, a company that administers private markets funds.

**Before Claude.** Manual processing limited growth. Someone had to read, key and check the document behind every capital call, distribution and quarterly valuation, and each new fund added to the pile. Specialists also lost time searching, because policies, procedures and client guidance sat in different systems, funds and jurisdictions. Finding the right answer took longer than acting on it.

**Choosing the technology.** The company judged its options on accuracy in reading dense, varied financial documents and on the ability to run on infrastructure it already trusted. It selected Claude on Amazon Bedrock. Since Alter Domus was already on AWS, documents and queries stayed within the environment that its existing security and compliance controls covered. Governance and data protection were part of the design from the start.

**In operation.** The case study reported that the company's Claude-powered document processing engine was handling more than 132,345 documents a month, with 74% extracted without anyone touching them.

**At the time of the case study.** Alter Domus was taking the service directly to clients through two products. One was an AI assistant that lets clients ask questions of their own fund data. The other was a tool that reads and routes incoming client email.

**Planned for Q4 2026.** The company planned to begin piloting agents that start process steps on schedule and escalate the exceptions.